# Design note: delivering late instructions to Claude across products and platforms

**Context.** A tutoring application runs long sessions on `claude-sonnet-5-6`. Partway through, it sometimes learns that the student wants shorter explanations. The instruction must reach the model without invalidating the prompt cache's prefix, the unchanged beginning of the prompt that later requests reuse.

**Messages API path.** The application uses a mid-conversation system message, which `claude-sonnet-5-6` supports. It appends a message with `role` set to `"system"` to `messages`, at the spot where the new rule should begin to apply, and changes nothing earlier.

**Managed Agents path.** For sessions built on Managed Agents, the mechanism is a `system.message` event. The event governs the turn in which it is sent and all turns after it. Rewriting the agent's own `system` field is not an alternative, since that field is fixed for the duration of a session.

**Portability.** Mid-conversation system messages are stable on the Claude API, Amazon Bedrock, Claude Platform on AWS, Microsoft Foundry, and both the Anthropic managed and Google managed forms of Claude Models on Google Cloud. One restriction affects integration work: a deployment on Amazon Bedrock's bedrock-runtime must call InvokeModel, because the feature is not available through Converse.

**Data handling.** In the Messages API, the feature concerns the shape of the request. These system messages flow through the standard inference path, and once the response is returned nothing is stored server-side. The feature is eligible for zero data retention (ZDR), although restrictions apply to Covered Models.